From 16% to 54%: that is how the share of Anthropic's pull requests receiving substantive review comments changed, by the company's own account in March 2026. The lower figure describes the period before Anthropic adopted a multi-agent reviewer, and the higher one describes the period with it running on nearly every internal pull request. That reviewer is Code Review, a feature of Claude Code.